Each of Elena's CI jobs starts on a new machine, so her TypeScript release-notes agent forgets what it did in the previous job. She has an AWS account and wants the next runner to carry on the conversation.

The Claude Agent SDK's S3 reference adapter fits. It is a session store, mirroring transcripts to an S3 bucket that her AWS account owns. She copies it from `examples/session-stores/s3` in `anthropics/claude-agent-sdk-typescript` and installs `@aws-sdk/client-s3`:

```typescript
import { query } from "@anthropic-ai/claude-agent-sdk";
import { S3Client } from "@aws-sdk/client-s3";
import { S3SessionStore } from "./S3SessionStore";

const bucket = process.env.TRANSCRIPT_BUCKET;
if (!bucket) {
  throw new Error("Set TRANSCRIPT_BUCKET");
}

const store = new S3SessionStore({
  bucket,
  prefix: "transcripts",
  client: new S3Client({ region: "us-east-1" }),
});

for await (const message of query({
  prompt: "Continue where we left off",
  options: { sessionStore: store, resume: "previous-session-id" },
})) {
  // ...
}
```

The first job passes only `sessionStore: store` and saves `session_id` from the result message. A later job, possibly on a different host, supplies that ID as `resume` while running from a matching working directory.